**Q: We want a daily view of chat projects: how active each one is, who made it, and a breakdown by team. What does the beta Analytics API offer for that?**

Three types cover it. `BetaAnalyticsProjectActivity` holds per-project activity data for a given day. `BetaAnalyticsProjectCreatorActor` is the user who created the project, identified by user ID and email address. `BetaAnalyticsProjectGroupBy` is the dimension for grouping chat project activity, and it has two values:

```
BetaAnalyticsProjectGroupBy = "rbac_group_id" or "user_id"
```

Choose `"rbac_group_id"` for a breakdown by group and `"user_id"` for a breakdown by individual user. Unlike the grouping type for skills, this one has no `"product"` option.